**Worked example: an SSH Code session in Claude Desktop v1.12603.1**

Priya was running a Code session over SSH in Claude Desktop v1.12603.1, the release of 2026-06-11, and had asked Claude to repair a numerical test suite.

She first wanted to read the module under test. That release had extended the Files panel to remote and SSH sessions, so she searched the session's files there and opened the match in the file viewer. The viewer had also gained a Show in Files button in the same version.

Claude then started the tests as a background Bash command. Priya clicked the running-tasks button on the activity indicator, new in v1.12603.1, and the Tasks panel opened. To follow the tests themselves she opened the Bash row in the Background tasks panel. Those rows had just become expandable to show their output, and because the command was still running she saw a live tail of it.

Claude's explanation of the failure included a formula. Claude Code transcripts had rendered math, both inline and block expressions, since v1.11187.4 (2026-06-05), so it appeared as rendered math. Below it was a corrected function. A triple-click selected the whole code block, and the right-click menu offered actions to copy a code block or inline code. Both also dated from v1.11187.4.

Before closing, she dragged this project to the top of the Claude Code sidebar. Drag-to-reorder had come with v1.11187.4, together with A→Z sorting for projects.